**Why MCP calls show up as "mcp_tool" in Claude Code telemetry**

*Q: Funny thing: some MCP permission events tell me the server and tool, while others just say `mcp_tool`. I haven't set `OTEL_LOG_TOOL_DETAILS`. Why the difference?*

Look at `tool_source` on the `claude_code.tool_decision` OpenTelemetry event. The value `"sdk_host_builtin_mcp"` marks a server that Claude Desktop provides in-process in a session it owns. For those tools, Claude Code includes `mcp_server_name` and `mcp_tool_name` even when `OTEL_LOG_TOOL_DETAILS` is off.

User-configured servers reported as `"mcp"` work differently: the event's `tool_name` is literally `"mcp_tool"`. To learn which server and tool were involved, set `OTEL_LOG_TOOL_DETAILS=1` and read `mcp_server_name` and `mcp_tool_name` from `tool_parameters`.